`client.messages.create(...)` is the Anthropic Python SDK method for sending a plain-text mid-conversation system message, an operator instruction placed inside the history. The `messages` list ends with `{"role": "system", "content": "..."}`, positioned directly after a user turn. To read the answer, the code iterates over `response.content` and prints `block.text` for each block whose `type` is `"text"`. The example uses Claude Opus 5.6.

```python
client = anthropic.Anthropic()

response = client.messages.create(
    model="claude-opus-5-6",
    max_tokens=1024,
    messages=[
        {"role": "user", "content": "Review process() in utils.py for performance issues."},
        {"role": "system", "content": "From now on, every suggestion must include explicit type annotations."},
    ],
)

for block in response.content:
    if block.type == "text":
        print(block.text)
```